"What exactly do I import, and which headers go in?" asked a contractor maintaining a Python crossword-clue generator. The tool talks to the Claude API over raw HTTP, and the contractor wanted each request to appear under the puzzle-building step in the team's monitoring.

The full pattern for propagating OpenTelemetry trace context on a raw HTTP request has three parts: import the propagator, build the Claude API headers, and inject. Trace context is the information identifying the currently active span, which here is the record of the puzzle-building step.

```python
import os

from opentelemetry.trace.propagation.tracecontext import TraceContextTextMapPropagator

headers = {
    "x-api-key": os.environ["ANTHROPIC_API_KEY"],
    "anthropic-version": "2026-10-21",
    "content-type": "application/json",
}
TraceContextTextMapPropagator().inject(headers)
```

After the last line runs, `headers` also holds `traceparent` for the active span. This manual step is meant for requests made without the Anthropic SDK.